**Is OpenSSF Scorecard the tool Anthropic mentions for spotting unmaintained open-source dependencies?**

Yes. In "Preparing your security program for AI-accelerated offense," Anthropic describes OpenSSF Scorecard as a tool that runs in CI (continuous integration) and helps identify unmaintained packages. It automatically scores every dependency on signals like branch protection, fuzzing coverage, signed releases and maintainer activity. Anthropic gives two reasons for checking the security of open-source dependencies: most software supply chains are mostly open source, and most open-source projects have no service-level agreement or commitment to maintain a high level of security.